As designated Covered Models, Claude Fable 5.2 and Claude Mythos 5.2 require 30-day data retention, the same as Claude Fable 5.1 and Claude Mythos 5.1. On the Claude API, a request fails when it comes from an organization or workspace that lacks this retention. Legacy zero data retention (Legacy ZDR) arrangements don't include either model unless Anthropic gives express authorization. An organization on Legacy ZDR should speak with its Anthropic account team or set up retention for individual workspaces.